The Claude for Nonprofits plugin, Anthropic's pre-installed set of skills and integrations for verified nonprofits, has one skill area called "knowing your organization" and another for marketing. The "knowing your organization" skills cover a map of where the organization's records live, its voice guide, and answers from its AI policy. The marketing skills cover campaign planning, content review and decks.